**Is the Opus advisor checkpoint only about file edits?**

*From memory it's one line saying "ask before you write." Did I miss something?*

You are remembering half of it. For the Claude API's advisor tool (beta), where the executor model consults a stronger advisor model, Anthropic's checkpoint block for an under-calling Opus executor has two parts. The first covers responses that would be pure analysis or a recommendation, with simple factual lookups and arithmetic excepted:

```text
Call advisor for design, architecture, and risk questions where you won't touch a file. If your response would be analysis or a recommendation with no other tool calls, call advisor first. That judgment call is exactly where a second opinion is highest-value. (This does not apply to simple factual lookups or arithmetic; those you answer directly.)
```

The second requires a consult before the first state-changing action:

```text
Hard rule: your first write_file, edit_file, or state-changing bash call on a task must be preceded by an advisor call in the same or an earlier turn. Read-only orientation commands (ls, cat, grep, find) are not state-changing. This is a checkpoint, not a difficulty judgment. It applies to one-line edits too.
```

Add the block to the system prompt only after observing skipped consults that would have helped.